On a laptop used daily for prototyping a podcast-transcription service, an API key is exported in the shell profile. Its owner now has an admin token as well, and wants to run terminal commands that connect a Google Cloud bucket to Claude using that token.

The task is customer-owned storage setup for Enterprise Frontier Safeguards (EFS), a Claude Platform beta in which a workspace's Sealed Safety Data stays in your own cloud bucket. The `ant` CLI reads credentials from the environment, and if `ANTHROPIC_AUTH_TOKEN` and `ANTHROPIC_API_KEY` are both present, it sends the API key. Exporting the token is therefore only half the job:

```bash
export ANTHROPIC_AUTH_TOKEN="<org:admin access token>"
unset ANTHROPIC_API_KEY
```

The token needs the `org:admin` scope and an account with the admin role. It doesn't last long, so a 401 error calls for a new one.